**Design note: running and tracing Claude Managed Agents on AWS**

Two AWS routes lead to Managed Agents, both in beta: Claude Platform on AWS, which Anthropic operates, and Amazon Bedrock. The Bedrock route has its own SDK client and a reduced feature set. The first-party Claude API also has the beta, while Vertex AI and Microsoft Foundry do not support Managed Agents.

This design calls for self-hosted sandboxes, which decides the route. They are in beta on the Claude API and Claude Platform on AWS only, so Bedrock is ruled out and Claude Platform on AWS is selected.

That selection brings three constraints:

- **Worker credentials.** The worker signs in with IAM/SigV4, or with an AWS-Console API key together with `AnthropicSelfHostedEnvironmentAccess`. Console environment keys do not function on this platform.
- **Memory.** A session on a self-hosted environment cannot attach a memory store.
- **Work endpoints.** The list call `GET /v1/environments/{id}/work` is unsupported, and the remaining work endpoints are usable.

For observability, OpenTelemetry tracing comes in two forms. SDK spans are produced inside the application by the SDKs and are in beta on all five platforms. API spans go to destinations, cover the Messages API and Managed Agents, and are in beta only on the Claude API and Claude Platform on AWS. On the latter, a destination is added in the Console or through Amazon's gateway with SigV4 and IAM. The Bedrock route would have supplied SDK spans alone.